# Lab Exercise: One Support Bot, Three Languages (Claude API, Python SDK)

**Objective.** Build a single customer support function on Claude Opus 5.6 that answers in Italian, Korean or Indonesian. One chatbot can serve customers in many languages, so the exercise uses one code path instead of three.

**Platform.** The lab runs on the Claude API, where multilingual support is Available for all models through both the Messages API and Managed Agents. This exercise uses the Messages API.

**Step 1: pass the customer's language choice into the system prompt.**

```python
import anthropic

client = anthropic.Anthropic()

def answer(language, question):
    message = client.messages.create(
        model="claude-opus-5-6",
        max_tokens=1024,
        system=f"Always respond in {language}, regardless of the language the user writes in.",
        messages=[{"role": "user", "content": question}],
    )
    return message.content

for language in ["Italian", "Korean", "Indonesian"]:
    print(answer(language, "How do I change my delivery address?"))
```

The system prompt is the most reliable place for the language instruction, since it stays stable across every turn of a conversation.

**Step 2: refine the prompt.** General prompt engineering techniques apply to multilingual work and raise the quality of the output, so revise this prompt the way you would revise an English one. For better fluency, also try asking for "idiomatic speech as if it were a native speaker."

**Step 3: measure.** Write down success criteria for a good support answer, then build an evaluation and run it separately for Italian, Korean and Indonesian. Ordinary evaluation methods work here, and every supported language gets its own result. Write the Korean test questions in native script rather than transliteration.

**Deliverable.** Submit the final system prompt and three sets of evaluation results, one per language.